Every Monday, an operations analyst at a freight company copies thousands of spreadsheet rows into a prompt and asks Claude for one figure: last week's total fuel spend. The request is enormous and the reply is a single number.

Two Claude API features fit together here. The Files API stores an uploaded file and returns an ID for it. The code execution tool gives Claude a sandbox in which to run code. After the CSV is uploaded and mounted into that sandbox, Claude runs pandas (a Python data analysis library) against it, and only the answer reaches the context window instead of the whole file.

This approach suits computing an aggregate from a big file. It differs from a job where Claude must read the rows themselves to weigh them. Code execution also bills sandbox container time at an hourly rate beyond a free monthly allowance.